Reaching Claude on Vertex from a containerized desktop calls for a region, a project ID and a Google Cloud credentials file. Preparation takes two commands, one to build the image and one to log in:

```bash
docker build . -t computer-use-demo
gcloud auth application-default login
```

Next, `docker run` receives the provider, region and project, plus a mount that places `application_default_credentials.json` at the same path under `/home/computeruse`:

```bash
-e API_PROVIDER=vertex \
-e CLOUD_ML_REGION=$VERTEX_REGION \
-e ANTHROPIC_VERTEX_PROJECT_ID=$VERTEX_PROJECT_ID \
-v $HOME/.config/gcloud/application_default_credentials.json:/home/computeruse/.config/gcloud/application_default_credentials.json \
```

`VERTEX_REGION` and `VERTEX_PROJECT_ID` are shell variables exported beforehand. This sequence is the Vertex quickstart of the Anthropic Computer Use Demo.